Members of a gym chain message an agent about class times and opening hours. Only the occasional request for a training-history spreadsheet makes it run code, yet the developer sees a sandbox start for every conversation.

That follows from the default of `scheduler.sandbox_claim` on a self-hosted Claude Managed Agents server. With `immediate`, a worker can start the session's sandbox as soon as the session is created, which makes the first tool call wait least.

The alternative suits the gym. With `scheduler.sandbox_claim: tool_call` in the settings file, a worker can start the sandbox only at the first tool call that needs one, and a session that makes no such call uses no sandbox. The cost is a longer wait on that first call. The matching environment variable is `CMA_SCHEDULER__SANDBOX_CLAIM`. A product where nearly every session runs code is better served by `immediate`.